**Q: Why would a plugin that already ships dozens of skills need one for building more? I run a niche business and I'm curious what the thinking is.**

Anthropic's Small Business plugin includes the `build-agent` skill so that it doesn't have to ship every industry's workflow. The skill's own argument is that no catalog can cover cases like a septic contractor's permit routine or an insurance agency's carrier commission reconciliation. Instead of waiting for someone to package those routines, the owners who perform them can build them. `build-agent` takes something the owner does every week and turns it into something they ask for by name. Its description puts it this way: "This is how a business gets a workflow nobody shipped for them."